The system prompts release notes in the Claude Platform documentation include an entry for Claude Opus 4.8, at https://platform.claude.com/docs/en/release-notes/system-prompts/overview#claude-opus-4-8. That entry publishes the system prompt that Claude Opus 4.8 uses on claude.ai and in the Claude apps. Claude Opus 4.8 (model ID `claude-opus-4-8` on the Claude API) is a legacy model that was released on May 28, 2026.